The TikTok for Business plugin for Claude, which links Claude to the TikTok Ads platform, names three app tools on its marketplace listing: `app_info_get`, `app_list_get` and `app_optimization_event_get`. The same listing includes `pixel_list_get` and `custom_conversion_list_get`, as well as the reporting tool `report_integrated_get`. Performance reporting is one of the four core advertising functions the listing says the plugin's server exposes.